**Q: I read our Claude Tag Slack workspaces with Terraform, and what I really want is the settings that end up applying in each one, organization defaults included. How do I get that?**

Set `include_inherited` to `true` on the `anthropic_beta_claude_tag_slack_workspaces` data source of the Anthropic Terraform provider (public beta).

```hcl
data "anthropic_beta_claude_tag_slack_workspaces" "effective" {
  include_inherited = true
}
```

Each workspace's `settings` attribute then holds what applies in that workspace once the organization's Slack defaults are taken into account, and every member of its `sources` attribute names the level a value comes from. When `include_inherited` is `false` or left out, `settings` holds only what each workspace itself stores.